# How to start Buddy in Claude Code

Anthropic's changelog on claude.com announced that Buddy was available in Claude Code. The announcement gave an eligibility rule, an end date and a single instruction for getting started.

**Step 1: Check the account's plan.** The changelog named three account types for Buddy: Pro, Max, and Ultra.

**Step 2: Check the date.** Buddy was offered for a limited window. The changelog's wording was "Now hatching on Pro, Max, and Ultra accounts through Jan 3," which makes January 3 the last day of the announced period.

**Step 3: Type the command.** Buddy is started from inside Claude Code with a command that begins with a slash:

```
/buddy
```

As an example, a developer with a Max account who opened Claude Code during the announced window would type `/buddy` to begin. A developer on Pro or Ultra would type the same command.

## Other Claude Code news listed with Buddy

Two more Claude Code updates appeared on the same changelog page, each at a different release stage. SSH sessions in the Code tab of Claude Desktop were described as generally available, which lets a user run Claude Code on a remote machine that the user manages. Anthropic also said it was testing a way for Claude Code to react to events from MCP servers, and it asked for feedback on that test. Of these three Claude Code items, Buddy was the one announced with an end date.